Replaying earlier model turns from an OpenAI-style conversation to Claude preserves their text and their tool calls. Anthropic's OpenAI SDK compatibility layer handles both plain strings and `text` parts, as well as the `tool_calls` and `function_call` fields. Refusals are dropped, whether they appear as a `refusal` content part or as the `refusal` field, and so is `audio`. These rules apply to entries in `messages` whose role is `assistant`.